A civic-tech group feeds years of city council transcripts into one request so that residents can ask how a vote evolved. The service was built on Claude Opus 4.6, and a comment in its code warns, "Don't touch this header, or the big inputs break." Now the group is switching to Claude Opus 5.6 and is afraid to delete the line.

It can go. Claude Opus 5.6 serves its full 1M token context window without a beta header. Applications coming from Claude Opus 4.6 or Claude Opus 4.7 should remove any header that they send for it.

Coming from Claude Opus 4.6 specifically, the group should also recheck the size of its inputs, since the same text can take up to about 35 percent more tokens on Claude Opus 5.6. Token counting is the way to check client-side estimates.